**A nightly check that no longer scrapes a web page**

A court-sports scheduling startup has a pre-deploy script that downloads a public web page, hunts for Claude Sonnet 5's size limits with regular expressions, and compares them with the app's settings. Any change in page layout breaks the script.

Claude Platform offers the Models API for this purpose: code can query a model's limits and capabilities programmatically. The script can ask the Models API about the model whose Claude API ID is `claude-sonnet-5` and compare the answer with the app's configuration, with no HTML parsing.

As a sanity check on the first run, Claude Sonnet 5's published limits are a 1M-token context window and 128K max output tokens on the synchronous Messages API. The higher 300k output limit applies only to the Message Batches API with the `output-300k-2026-03-24` beta header.